To get a cron-scheduled agent running again after its subagent was archived or its model retired, work from the agent outward. Change the agent first, by removing or replacing the subagent or by making the changes for the model. A Claude Managed Agents (beta) scheduled deployment keeps its agent version, so next update the deployment, sending the unchanged agent ID in `agent` (C# and Go: `Agent`). Finally, unpause the deployment if it was paused. The same sequence applies ahead of time to a model that is retiring.